Going over a Claude Managed Agents (beta) rate limit produces an HTTP `429` response with the error type `rate_limit_error`. Applications that call through the Anthropic SDK get an automatic retry, because the SDK reads the wait time from the response. A client making raw HTTP calls can do the same by pausing for the number of seconds given in the `retry-after` header.